# Glossary: terms in a /claude-api migrate run

Developers who use `/claude-api migrate`, the part of the `claude-api` Agent Skill that upgrades a codebase to a newer Claude model, meet the following terms. They describe the behavioral side of a migration and the work that remains for a person.

**Effort calibration.** A recommendation of where to start with `output_config.effort` on the target model. For Claude Opus 5 an example is the default, `high`. For Claude Opus 4.8 and Claude Opus 4.7 an example is `xhigh`, suggested for coding and agentic use cases. The value is a starting point.

**Prompt-behavior tuning.** The flagging of prompts whose effect might change on the target model. Four kinds are flagged: length-control, tool-triggering, subagent, and instruction-following prompts.

**Silent default handling.** An edit that applies to Claude Opus 4.8 and Claude Opus 4.7 when an application surfaces reasoning to its users. The skill opts back into thinking summarization with this setting:

```text
thinking.display: "summarized"
```

**Running explanation.** The commentary given while the skill edits, which states what is being changed and the reason for it.

**Verification checklist.** The list that closes a migration and names what you should confirm yourself. It typically has three kinds of item:

* integration tests
* prompts that control length
* new cost and rate limit baselines

Length-control prompts show up twice in this process, first among the prompts that the skill flags and again among the items that the developer typically verifies at the end.